The move to the new Claude experience, which merges Claude Cowork and chat, brings an account's existing work along. Chats, Cowork tasks, projects, settings, connectors, skills, artifacts, and files all carry over. Cowork tasks appear together with chats in one Recents list, and they open as they did before so they can be continued. The model picker and the "Code" tab stay where they were. On Enterprise plans, tasks that ran on the user's computer open read-only if an admin turns Cowork off for the user's role or organization.